The team behind a recipe app has reserved Claude API capacity for its meal planner, which runs on Claude Sonnet 4.6. A developer is now adding a wine pairing feature on Claude Opus 4.8 and has penciled in the same reserved capacity for it.

She needs to check the contract first. The reservation is a Priority Tier commitment, under which the API prioritizes requests above all others, and each commitment names one specific model version. Both models support service tiers, but a commitment made for Claude Sonnet 4.6 is a commitment for that version.

To see how a pairing request was handled, she can read the assigned tier in the Python SDK:

```python
client = anthropic.Anthropic()

message = client.messages.create(
    model="claude-opus-4-8",
    max_tokens=1024,
    messages=[{"role": "user", "content": "Pair a wine with mushroom risotto."}],
    service_tier="auto",
)
print(message.usage.service_tier)
```

Priority Tier commitments are no longer available for purchase.